During a rehearsal, a senior banker points out that the segment figures on a slide don't add up to the total, then asks where one market number came from. Nobody on the deal team can say.

Two categories of the Mapping Verification Checklist cover these failures. The checklist, run before formatting, is in `slide-templates.md` in the pitch-deck skill of the Pitch Agent plugin (Anthropic's anthropics/financial-services GitHub repository).

Logical Consistency requires that included and excluded segments are logically coherent, historical data precedes projected data chronologically, comparison data uses consistent time periods, and totals and subtotals sum correctly.

Source Attribution requires that every data point can be traced to a source, source names and publication years are recorded, and footnote numbers are assigned for special notes.

The team corrects the sum, then finds and records the name and publication year behind the market number.